Overnight, an agent reconciles supplier catalogs for a craft supplies wholesaler. One morning the work is incomplete, yet the developer's monitor shows a quiet session and never raised an alert. She wonders whether the agent finished or was stopped.

The agent runs on Managed Agents, where streaming refusals are always on (status Beta, on the Claude API and Claude Platform on AWS). A refusal means that a safety classifier stopped the response for a possible policy violation. When that happens, the turn ends and the session goes idle, which shows up as a `session.status_idle` event in the session's stream.

Her monitor should inspect that idle event before recording success. The turn counts as refused if `stop_details.type` or `stop_reason.type` on the event is `"refusal"`. A refused turn then gets flagged for the morning shift and not marked as a finished reconciliation.